**I took beta headers on Claude Platform to be version pins, like locking an API release. Is that what the thinking titles one does?**

A beta header serves a different purpose: it gives you access to experimental features and new model capabilities before they become part of the standard API. Thinking titles, the short lines that tell users what Claude is working on while it reasons, are one such feature, and `thinking-display-titles-2026-12-01` is the header that enables them.

Send it with each Messages API request that asks for titles. The Python SDK takes it as `betas=["thinking-display-titles-2026-12-01"]` on `client.beta.messages.stream`, alongside `thinking={"type": "adaptive", "display": "titles"}`. Without the header, `"titles"` returns a 400 error. Be aware that HIPAA-enabled organizations get a 400 for sending it, and that on Amazon Bedrock's `bedrock-runtime` endpoint Claude 4.6 and earlier models might reject it.